Who writes the shutdown handler for a self-hosted worker in Claude Managed Agents (beta)? If the worker is a standalone process built on the SDK, you do: catch SIGINT and SIGTERM and cancel the worker from that handler, because `EnvironmentWorker` installs none. If you would have no such code at all, and still see an in-flight tool call canceled, its error result posted and the work item marked `stopped` on either signal, that is the built-in behavior of the `ant` CLI.